Sample size appears in Section 10, Statistical Considerations, and reporting of adverse and serious adverse events (AE/SAE) appears in Section 9, Study Assessments and Procedures. Before them come Section 7, Study Intervention, and Section 8, Study Intervention Discontinuation and Participant Discontinuation/Withdrawal. After them come Section 11, Supporting Documentation and Operational Considerations, and Section 12, References. Together these form the second half of a protocol produced by the clinical-trial-protocol skill in the healthcare plugin of Anthropic's anthropics/healthcare repository.